`client.beta.sessions.resources.add` is the Python and TypeScript SDK method that attaches a resource to a Managed Agents (beta) session. The name departs from the pattern set by agents, environments, sessions, and vaults, which all use `create`. Session resources have no `create` method; their methods are `add`, `retrieve`, `update`, `list`, and `delete`. The Go SDK spells it `client.Beta.Sessions.Resources.Add`.